**Checking members' spending caps after a Claude Team to Enterprise move**

A spending cap on an individual member may no longer fit once an organization has moved from Claude Team to Enterprise. Part of the recommended post-migration review, for self-serve and sales-assisted migrations alike, is to look at every member's per-user spend limit and either change it or remove it when it doesn't suit the Enterprise setup. Admins do this by opening Organization settings > Usage.